Experiments that run while nobody is watching should not alter the real project, and creating a branch is not the approved way around that. For Claude API latency work with the user absent, the edits and their timing happen in a duplicate placed in a temporary directory to which the session already has write access. On return, the user finds the original files intact and every change, timing code among them, delivered as a patch file. The claude-api skill's `/claude-api latency-optimize` workflow fixes this in its ground rules.